**`file` session resources and staging**

`file` is a session resource in Claude Managed Agents (beta), and it is a feature of cloud environments, where Anthropic runs the sandbox and manages file mounting. A self-hosted sandbox, which runs on your own infrastructure, doesn't support it. In that setup you stage the agent's input files yourself. Sessions that relied on `file` resources need this staging step after a switch to a `self_hosted` environment.